# Two proxy answers in Claude Desktop on 3P

Two terms describe most proxied traffic in Claude Desktop on 3P. The *pinned key* is either of two managed configuration keys: `egressProxyUrl`, which holds a proxy URL, or `egressProxyPacUrl`, which holds the URL of a PAC (proxy auto-configuration) script. Pinning needs Claude Desktop 1.44121.1 or later. The *app proxy* is the pinned key's proxy when a key is set and the operating system's proxy otherwise, with PAC rules applied to each request.

The app's own connections use the app proxy. These include the app window, in-app sign-in, the connection test, the model list, Web Fetch in the Claude tab, and remote managed MCP servers. The sandbox download from `downloads.claude.ai` goes the same way, as do telemetry and crash reports to Anthropic when they are enabled.

The agent, meaning the Claude Code engine that the app runs for sessions in the Claude and Code tabs, works differently. Its inference requests use one proxy, resolved for the inference endpoint from the pinned key or the OS, or they follow Claude Code managed settings if those are deployed. That single proxy also carries the agent's web fetches, plugin installs, and own remote MCP connections in Code sessions. In the Claude tab, it carries the agent's connections to remote MCP servers bundled by a marketplace plugin or a user-added plugin.

A web fetch therefore has two possible routes. In the Claude tab the app makes the request through the app proxy, while in a Code session the agent makes it through the inference proxy.

OpenTelemetry export to your collector divides along the same line. The app's own events leave through the app proxy, and Claude Code metrics and logs leave through the single proxy used for inference.